**My file tool reports sizes in characters, not tokens. Roughly how many characters can Claude Opus 4.8 take in, and does it have to be text?**

Claude Opus 4.8 has a context window of 1M tokens, which works out to about 2.5M Unicode characters, or roughly 555k words. Those conversions apply to the current tokenizer, the component that splits text into tokens, which was introduced with Claude Opus 4.7. Treat them as approximations rather than exact limits: a 1M-character document would take up around 400K tokens by that ratio. Input doesn't have to be text alone, because Claude Opus 4.8 accepts both text and images. Its output is text.